Meeting notes, a message or a request in everyday language can be turned into GoHighLevel tasks from a Claude chat, either a single task or several at once. Customer, date, time and owner are set for every task, and approval comes before anything is added. Requests like "remind me" or "add a task or to-do" are what this is built for, and the skill responsible is add-tasks, part of the Task Manager for GoHighLevel plugin.